**Where the `resource_metadata` URL can point**

The `resource_metadata` URL, sent in the `WWW-Authenticate` header of a remote MCP server's `401`, tells Claude where to fetch the protected resource metadata, the JSON document naming the authorization server. It can be any HTTPS location that serves the document, and it does not have to sit on the MCP server's origin.

```http
HTTP/1.1 401 Unauthorized
WWW-Authenticate: Bearer resource_metadata="https://mcp.example.com/.well-known/oauth-protected-resource"
```

That freedom makes it the most reliable discovery path on serverless or edge platforms that only route requests under a path prefix and can't serve `/.well-known/*` at the root.